Every message sent to a city's pothole reporting line should become a structured record. The developer's workaround is a loop that resends the request whenever Claude replies in prose rather than calling the record tool.

Forced tool use on the Claude API addresses this: it makes Claude call a tool even when it could answer directly. The `tool_choice` parameter controls it. Type `tool` requires a tool that the developer names, and type `any` requires a call but lets Claude pick the tool.

```python
tool_choice={"type": "tool", "name": "file_report"}
tool_choice={"type": "any"}
```

Model support must be checked first. Claude Opus 5 accepts forcing. Claude Fable 5.2 and 5.1, Claude Mythos 5.2 and 5.1, Claude Opus 5.6 and 5.5, and Claude Sonnet 5.6 and 5.5 return a 400 error for both types. Forcing also fails with manual extended thinking (`thinking: {type: "enabled"}`).